**`stop_details.recommended_model`: busy model versus a zero limit**

`stop_details.recommended_model` separates two kinds of blocked fallback in server-side fallback (Claude API, beta). If the fallback model is rate limited or overloaded, the field names that model. If a workspace rate limit of 0 blocks the model, the field is `null`. Either way, the response is the previous model's refusal, and no later entry in `fallbacks` gets a turn. The caller never sees the fallback model's 429 or 529 error.